**Timing question. Are Inference hooks events after-the-fact notifications, or can my server still stop the action?**

All three events arrive ahead of the action they guard, so the verdict from your AI security server (the HTTPS service your Claude Enterprise organization points the hooks at) comes first.

- `prompt` fires once for each governed inference request, before inference starts.
- `tool_call` fires when Claude's response contains tool calls, before any of them runs. Your organization gets it only with **Validate tool calls** on.
- `file` fires for a file that a file check covers, before the file is stored. It requires **Check files**, and file checks are in beta.

Both `prompt` and `tool_call` also depend on **Check prompts and tool calls**, which is on by default.